**Troubleshooting: the Plugins API refuses an upload or a delete**

*Symptom.* An integration for a Claude Enterprise organization calls `POST /v1/organizations/plugins/{plugin_id}/versions` or `DELETE /v1/organizations/plugins/{plugin_id}` with a `write:plugins` key, and the change is not allowed.

*First check: who owns the plugin?* Read `owner.type` on the plugin object. The value `user` means that the plugin sits in one member's personal marketplace (a marketplace is a container of plugins). For such a plugin, uploading a version returns `403`, and so does choosing the served version, which is the version members receive. Only the member can choose that version, in claude.ai. The API can still read the plugin's details and download its files, and it can delete the plugin when its marketplace is `manual`. Access to it is governed by shares, which the member alone manages in claude.ai.

The value `organization` means that the plugin is manageable through the API, and its installation settings determine who can use it. One exception remains, and the second check finds it.

*Second check: what is the marketplace's source?* Look up the plugin's `marketplace_id` with `GET /v1/organizations/plugin_marketplaces/{marketplace_id}`. A `manual` marketplace is filled by uploads, made in claude.ai or, for organization marketplaces, through the API. A `github`, `gitlab` or `public_git` marketplace is synchronized from a Git repository connected by its owner.

*Fix for a synchronized marketplace.* Even an organization-owned plugin cannot receive uploads or be deleted through the API there. The restriction exists because the following synchronization would undo the upload or the deletion. Make the change in the Git repository instead.